Sofia is building an internal support tool in Python, and a colleague maintains its TypeScript twin. They want Claude working inside the tool, with every message shown in their own interface. Her prototype saves Claude Code conversations to text files and reads them back, which feels clumsy for a real application.

The Agent SDK is the fit when Claude is embedded in a TypeScript or Python app. With it, the application receives each message programmatically, so there is no exported text to pick apart.

The other Claude Code interfaces serve different triggers. `/export` yields a transcript rendered for a person to read. `claude -p` with `--output-format json` captures a single non-interactive run. The `transcript_path` field given to hooks and status line commands serves scripts that react to session events. Because Sofia's own app drives the conversation, both versions of the tool use the Agent SDK.